**Will the Anthropic Ruby gem keep my CLI sign-in fresh in the background? I'm on 2.22.0.**

No. Through at least version 2.22.0 of the `anthropic` gem, the Ruby client never renews a sign-in made with `ant auth login`, the Anthropic CLI's login command. `Anthropic::Client.new` can take its credentials from that profile, but renewal of the sign-in will not come from the client.

"At least" matters in that statement: 2.22.0 is affected, and later versions may be too, so don't assume an upgrade fixes it. If your Ruby application, including one that uses Claude Managed Agents, can't live with the limitation, the no-argument client also resolves credentials from the `ANTHROPIC_API_KEY` or `ANTHROPIC_AUTH_TOKEN` environment variable.